When a developer using Claude Code wants Claude to have the context it needs for the work, two tools are available: the habits they use when writing prompts, and a file named CLAUDE.md. Claude Academy lists this pairing as "Giving Claude context," one of its starting topics for Claude Code, with a link to code.claude.com.